**Surely an old repo name in my saved Claude Tag Bundle list is harmless, just a dead entry?**

It can do real harm. After a GitHub repository is renamed, another repository can take its former name. If your stored list still carries that former name and you send it in an update, the entry can grant Claude access to the repository that took the name.

With the Claude Tag API (beta, Claude Enterprise organizations only), read the Bundle first and update your stored names from the result. In Python:

```python
client = anthropic.Anthropic()

result = client.beta.organization.claude_tag.bundles.repositories.retrieve(
    "capp_011CZkZjLP1cWxj5EtMmdgbq"
)
```

That single request returns both `repositories`, the write access list, and `read_only_repositories`. Send the update only after your copy reflects the current names.